A Legacy Zero Data Retention (ZDR) arrangement changes the setup order for Enterprise Frontier Safeguards (in beta) on Claude Platform on AWS. The Claude Console won't let you select the **Enterprise Frontier Safeguards** card for an existing workspace on **Legacy ZDR**. Add your bucket first and confirm it passes **Test setup**. Then create a new workspace on the Workspaces page, selecting the card and your bucket under both storage settings. To use your own key, create and register it, then attach it on the workspace's Data retention page.